**Glossary for Security posture records in claude.ai**

**Attestation.** A record of how your organization stands on a security control. People make attestations on the Security posture page in claude.ai. For each control, Anthropic stores the latest attestation, and it divides that record into two parts called the fields and the comment.

**Fields.** The first of the two parts. The fields include the control itself, the value, the time the attestation was made, an end date if it has one, and the account of the person who attested.

**Value.** The field that states the organization's standing on the control. It is one of three choices: Completed, Accepted risk, or Failed.

**Copied control value.** An extra item that the fields hold in some cases. For an automatic or information-only control, Anthropic may store a copy of the control's current value, captured at the moment the person attested. Not every attestation has one.

**Comment.** The second of the two parts. The Security posture page can put a question to someone while they attest, and the written answer saved with the attestation is the comment.

**Activity Feed record.** An entry, separate from the attestation, that the Activity Feed can hold about who attested. It is neither the fields nor the comment, and the comment's text never appears in it. Its deletion rules are also its own. The record remains after someone clears the attestation or replaces it with a new one, after the attesting person's account is deleted, and after the organization itself is deleted.